**Q: I followed the MCP Apps quickstart for Claude and added `icons` to my tool with `registerAppTool`, but they're missing from `tools/list`. I thought the SDK passed those along?**

Not in the version you're on. The quickstart uses version 1 of the MCP TypeScript SDK, `@modelcontextprotocol/sdk`, which sends a tool's `icons` through neither `registerTool` nor `registerAppTool`. With version 1 you have two choices: declare the icon in `serverInfo`, which gives every one of your apps the same icon, or answer `tools/list` yourself and include the `icons`.

Version 2, published as `@modelcontextprotocol/server`, does send tool icons through `registerTool`, and through `registerAppTool` in JavaScript. Whichever route you take, declared icons aren't offered in every Claude organization or conversation.